**Code review: moving a weather agent from Claude Opus 5 to Claude Opus 5.6**

The change swaps the model in a Claude API request but keeps this `tool_choice` value:

```json
{"type": "tool", "name": "get_weather", "disable_parallel_tool_use": true}
```

**Blocking: the request will fail.** The `tool` type obliges Claude to use the named tool, and its sibling `{"type": "any"}` obliges Claude to use at least one tool. Claude Opus 5 accepts both, as does Claude Fable 5, which explains why this worked before. Claude Opus 5.6 returns a 400 for either, so switching to `any` is no fix. The `auto` and `none` types still work. Please use:

```json
{"type": "auto", "disable_parallel_tool_use": true}
```

Also add a line to the prompt, such as "Use the get_weather tool to answer".

**Blocking: the handler assumes exactly one call.** Forcing a tool while disabling parallel use gave exactly one call on Claude Opus 5. That combination does not exist on Claude Opus 5.6. With `auto`, the flag means at most one call, and zero is possible. Check that the response contains a tool call, and retry the request if it does not.

**Suggestion: keep the arguments valid with `strict`.** Put `strict: true` on the tool definition:

```json
{
  "name": "get_weather",
  "description": "Get current weather for a location",
  "strict": true,
  "input_schema": {
    "type": "object",
    "properties": {"location": {"type": "string"}},
    "required": ["location"]
  }
}
```

Under `auto`, this keeps the arguments schema-valid when `stop_reason` is `tool_use`. Pairing `strict: true` with `any` is possible only on models that support forced tool use.